**Q: What does Claude for Manufacturing do with a quote if it can't find our burden rate anywhere? Does it fill in something typical?**

It does not. A rate counts as not on file when no `MFG_*` variable is set, nothing is confirmed in the plant profile, and the profile holds no placeholder either. In that case the plugin's quote-build skill instructs Claude not to substitute a plausible rate. Claude is to produce the cost buildup up to the point where the rate is needed, then say exactly which rate is missing and which lines it blocks. The skill gives its reason directly: "A quote built on an invented burden rate is wrong in a way nobody will catch until the job runs."